Subscribers on any paid Claude plan gained access to Claude in the browser once Anthropic ended the beta period for its Chrome product. The changelog entry that announced this carried the title "Claude in Chrome is now generally available." Availability, as Anthropic stated it, covered every paid plan, and the product was no longer labeled a beta from that release.